Ahead of a quarterly review, a retail company's chief technology officer is asked for one number showing how far along the engineering group is with AI. She doubts that one figure can describe it, because her engineers write code with Claude Code every day while other parts of delivery have hardly changed.

Anthropic's on-demand webinar "From Claude Code to an AI-native SDLC" teaches a different way to assess progress. Viewers learn how to rate each stage of their software development lifecycle (SDLC) separately, without chasing a single maturity score. For this CTO, that means a rating for every stage in place of one overall figure. The session comes from Anthropic's Applied AI team, which shares the path it follows with enterprise engineering organizations toward an AI-native process in their own environment and under their own controls.